**Since the Claude MCP connector talks to the server for me, I assume it handles the OAuth login and token refresh too?**

Both jobs stay with you. The MCP connector beta in the Messages API accepts an access token for MCP servers that require OAuth, passed as `authorization_token` in the server definition. You complete the OAuth flow to obtain that token before calling the API, and you refresh it as needed.

```json
{
  "mcp_servers": [
    {
      "type": "url",
      "url": "https://example-server.modelcontextprotocol.io/sse",
      "name": "authenticated-server",
      "authorization_token": "YOUR_ACCESS_TOKEN_HERE"
    }
  ]
}
```

In practice, your application gets the token first and places the current one in `mcp_servers` on each request. For testing, the MCP inspector can walk you through the flow and produce a token. The Authorization part of the MCP specification explains the OAuth flow in detail.